**A single monthly figure per model, without summing days**

Claude's legacy Usage and Cost API fell back to daily buckets when `bucket_width` was omitted, because the default was `1d`. The Usage and Cost Analytics API (beta) does the opposite: with no bucket size given, each row totals the entire requested range, which suits a one-line-per-model monthly summary. Daily rows must be requested explicitly, an `ending_at` value must accompany any bucket size, and per-minute (`1m`) buckets allow at most 24 hours. The parameter controlling this is `time_bucket_width`.